Audit rights, standard contractual clauses, data-return mechanics, breach-notification timing and subprocessor rights have something in common: they are described as "the real data terms" of a vendor contract, carried by its DPA (data processing agreement). A reviewer who has not read that document can offer no more than a partial data-protection analysis. This is the position taken by the vendor-agreement-review skill in the commercial-legal plugin, published by Anthropic in the anthropics/claude-for-legal GitHub repository.